Reviewing a pull request for a language-exchange site, tech lead Oskar sees that a junior engineer generates a fresh random label each time someone joins a Zoom conversation, with no note on what the label means. He wants guidance to cite in his review.

The label is a tracking ID, passed as `trackingId` in the Meeting SDK Web join call. The partner-built Zoom plugin in Anthropic's knowledge-work-plugins repository gives three best practices in its Meeting SDK Web reference:

1. Use consistent IDs across sessions.
2. Don't include sensitive data in tracking IDs.
3. Document the tracking ID schema.

The first matches the purpose that the reference states, identifying users across sessions. The same reference notes that the IDs appear in meeting participant reports, dashboard analytics and webhook payloads. Oskar asks for one stable ID per learner, free of sensitive data, with its format written down.